**Q: Let me check that I've understood Anthropic's `k12-lesson-differentiation` skill. The tiered worksheets end up on the Design canvas, but the teacher plan is a Claude Doc?**

Yes, with one condition. Under the skill's `rendering/claude-artifact.md` instructions, each tier worksheet becomes Design pages, the US-Letter pages on the lesson's Design canvas, because it is a page students write on. The teacher plan is a plan an adult reads, so it becomes a Claude Doc, but only when Claude Docs functionality is available. Without Claude Docs functionality, Claude is told to make every document Design pages, and the teacher plan goes on the canvas along with the worksheets.